**`None`, `null` and negative durations as sync intervals**

`None` for Python's `memory_sync_interval`, `null` for TypeScript's `memorySyncIntervalMs` and a negative duration for Go's `MemorySyncInterval` each disable memory support entirely on an `EnvironmentWorker` in self-hosted Claude Managed Agents (beta). Stores are neither downloaded nor synced. A session with stores attached runs without them even though its system prompt still describes them, so these values suit only workers whose sessions never attach stores. While memory support is on, such a session's work item fails if it arrives without its per-session `secret`.

```python
EnvironmentWorker(client, workdir="/workspace", memory_sync_interval=None)
```